To save time, a contractor setting up Claude Desktop on 3P for a game studio copied an OpenSSH `ssh` program into a shared tools folder that every developer can edit, and planned to point the app at it.

That location is the wrong target for `sshClientPath`, the managed-configuration key that gives the absolute path of the `ssh` program the app runs for SSH sessions in Code. The path should be one that users cannot write to. Anyone who can replace the program can see SSH passwords, and can get around both `sshClientPath` itself and `sshHostAllowlist`, the key that lists the hosts for which SSH sessions are turned on.

The contractor installs OpenSSH (7.6 or newer) in a location developers cannot modify, confirms that it exists on each device, and sets `sshClientPath` to that path.